**A setting that raises no error and changes nothing**

In a code-review bot, a dropdown maps "quick" and "deep" to different `reasoning_effort` values. Tested on Claude through the OpenAI Python SDK, both options succeed, and the developer assumes the dropdown works.

It does not. The OpenAI SDK compatibility layer for the Claude API ignores `reasoning_effort`. Most other unsupported fields are also ignored without an error, so a successful response is no proof that a field took effect.

Thinking through this layer depends on the model. On Claude 5 and later models and Claude Mythos Preview it is on by default, and the `thinking` field is omitted. Other models take it as an extra body field:

```python
response = client.chat.completions.create(
    model="claude-sonnet-4-6",
    messages=[{"role": "user", "content": "Review this function."}],
    extra_body={"thinking": {"type": "enabled", "budget_tokens": 2000}},
)
```

`budget_tokens` must be at least 1,024 and less than `max_tokens` or `max_completion_tokens`, whichever is set.